A QA lead at a desktop software firm can't have thousands of files checked by hand to confirm that a dependency-parsing script got them right. She needs a sample small enough to finish and mean enough to expose weak spots.

In the Claude Code Migration Kit, the prompt `prompts/01-dependency-map.md` defines that sample. Two skeptic reviewers verify the dependency map, and each takes 20 files. Half of each reviewer's files are random, drawn from non-overlapping halves of the file list. The other half are adversarial, with the categories split between the two. One reviewer takes the largest and most macro-heavy files. The other takes platform-specific variants and generated files, to confirm the script excludes them. The reviewers work in parallel with separate contexts, and their samples are disjoint.